**When a sandbox node holds an address that Claude Managed Agents sandboxes need**

Dropping all pod-to-node traffic on a Kubernetes sandbox node costs Claude Managed Agents sandboxes nothing unless the node holds an address they use. NodeLocal DNSCache is one case: the cache's address on port 53, over UDP and TCP. IPVS-mode kube-proxy is the other, covering cluster DNS on port 53, `cma-dispatcher` on TCP 8443, and any in-cluster server's Service address and port. Opening an address on all ports would expose the kubelet, so each exception specifies a single address, protocol and port. The exceptions are `-j ACCEPT` rules inserted before both the `PREROUTING` and `INPUT` DROP rules.